**Q: I want to hand over all six problems from a competition at once. How does math-olympiad deal with a whole set?**

For a full problem set, the math-olympiad skill in Anthropic's anthropics/claude-plugins-official repository launches one solver workflow per problem and runs them in parallel. Each uses the same verbatim prompt with a different problem statement. When all have returned, adversarial verification runs per problem, and the results are compiled into a single PDF. Problems that pass get their proof, and problems that abstain get "No confident solution" with partial notes.

The skill says not to solve all the problems in one agent's context, because each problem needs its own thinking budget and its own fresh-context verifier.